**Q: Which file does my customer actually run in AWS to create their S3 bucket setup for EFS, and do I have to fill in the IDs?**

Your customer runs only the file from the Create in AWS step of the **Connect storage** dialog box in the Claude Console. That applies to a customer-held Amazon S3 bucket used with Enterprise Frontier Safeguards (EFS).

The commands in that step already include your organization ID and the customer's user profile ID, so neither value needs adding by hand. The CloudFormation and Terraform copies in Anthropic's documentation are meant for reading and are not a substitute for this file.